**Getting a new iPhone. Do I have to rebuild my Claude widgets from scratch?**

No, the widgets themselves return. After you move to a new device, reinstall the Claude app, or sign in again, the custom widgets you made with Claude for iOS come back when you open the Claude app. What you entered in them, such as counts, streaks, and lists, is gone.

Expect a little setup. You may need to add the widgets to the Home Screen again, and to tap "Allow" again, which is how a widget gets access to a connected app, your location, Claude, or an outside website. Custom widgets are in beta on Pro, Max, and Ultra and need iOS 26.4 or iPadOS 26.4 or later.